An engineer embedding a sandbox library in her Linux tool protects a very long list of paths, and the command string it returns looks unlike the usual one:

```
/bin/sh -c '…' srt-args /proc/<wrapping pid>/fd/<n> bwrap … --args 9 …
```

Anthropic Sandbox Runtime (srt) produces this form for large profiles. The wrapped string runs as one argument of `sh -c`, which Linux caps at 32 pages (128 KiB with 4 KiB pages). When a profile would not fit with 4 KiB to spare for a prefix of the caller's own, srt writes its mounts to an unnamed file (`O_TMPFILE`) that the wrapping process holds open. The string opens that profile on fd 9, and bubblewrap reads it through `--args`. The file holds mount paths only; the environment and the command stay on the command line.